The backup has just finished loading when a grant writer at a nonprofit messages the admin: she forgot to download two proposal drafts that an agent produced after the upgrade. The nonprofit runs self-hosted Claude Managed Agents on Docker Compose, and Files API outputs written after the backup have to be downloaded while the new release is running.

There is still a way back. Until you swap the databases, the step that gives the restored database the current one's name, you can return to the new release. In the old Compose directory, where the restore has been running, stop the stack:

```bash
docker compose down
```

Then move to the new Compose directory and start it there:

```bash
docker compose up --build -d
```

The admin hasn't swapped yet, so he runs both commands in the terminal prepared for the restore and tells the writer to fetch her drafts.